**A workspace lookup table that is missing one ID**

A script that maps workspace IDs to names for a Claude Console cost report may find one ID with no match. A likely cause is the default workspace, which the beta Usage and Cost Analytics API reports under a real ID but which the standard listing skips. Passing the mystery ID to Get Workspace settles it, since the default comes back with the name `"Default"`. To have the table complete from the start, call List Workspaces with `include_default=true`.